A ski resort's snowmaking supervisor has teamed up with a developer to give Claude reusable guidance for nightly snow plans. They have been guessing at what an AI agent would need, and the guesses keep missing.

Agent Skills on Claude Platform fit this job. A Skill holds instructions in a `SKILL.md` file that Claude reads when they become relevant. Anthropic's recommended workflow divides the labor three ways. The humans supply domain expertise, here the supervisor's knowledge of slopes and equipment. One Claude instance, "Claude A," acts as the expert that identifies what agents need and refines the wording. Another instance, "Claude B," does real work with the Skill loaded and reveals the gaps. The team then revises the Skill according to what Claude B was observed doing, and sets its own assumptions aside.